**Troubleshooting: List Session Threads on Claude Platform on AWS**

This entry covers `GET /v1/sessions/{session_id}/threads`, the beta Claude Managed Agents endpoint that returns the threads of one session. Compare a request that misbehaves with this reference call:

```bash
curl https://aws-external-anthropic.$AWS_REGION.api.aws/v1/sessions/$SESSION_ID/threads \
    -H 'anthropic-version: 2026-10-21' \
    -H 'anthropic-beta: managed-agents-2026-04-01' \
    --aws-sigv4 "aws:amz:$AWS_REGION:aws-external-anthropic" \
    --user "$AWS_ACCESS_KEY_ID:$AWS_SECRET_ACCESS_KEY" \
    -H "x-amz-security-token: $AWS_SESSION_TOKEN" \
    -H "anthropic-workspace-id: $ANTHROPIC_AWS_WORKSPACE_ID"
```

**You ported the call from the Claude API.** Check the host, which on AWS is `aws-external-anthropic.$AWS_REGION.api.aws`. The reference call has no bearer token. It signs with `--aws-sigv4`, supplies the access key and secret through `--user`, and sends the session token in `x-amz-security-token`. Note that `$AWS_REGION` appears twice, in the host and in the signing string.

**You are unsure which Anthropic headers exist.** The endpoint accepts three, all marked optional: the string `anthropic-version`, the `anthropic-beta` array of `AnthropicBeta` values, and the string `anthropic-workspace-id`. The AWS reference call sends all three.

**You put the wrong identifier in the path.** The path parameter is `session_id`, a string that identifies the session. In the example response, the session id starts with `sesn_`, whereas ids that start with `sthr_` belong to threads.

**The order of results surprises you.** The `data` array of `BetaManagedAgentsSessionThread` objects lists the primary thread first and then the child threads in spawn order. The `next_page` field beside it is a cursor string, or null when nothing more remains.